A QA tester at a fintech startup is writing tests for code that calls the Claude API's beta External Storage endpoints, which manage buckets in an organization's own cloud account. He needs the right HTTP status for four failures so his mocks match real replies.

Two of the four use status 409. `storage_already_registered` comes when the organization already has External Storage for the bucket that it has not deleted, and `storage_changed_concurrently` comes when another request changed the storage setting while this one was running. The other two use status 400: `storage_verification_failed`, where the storage failed verification and `failed_checks` lists what to fix, and `unsupported_region`, where `provider_config.region` is not a region offering External Storage. Because each status covers more than one error, his tests assert on `error_code` as well as the status.